**Can someone show a TypeScript setup for a remote MCP server with lots of tools, loaded on demand?**

This Claude Agent SDK example in TypeScript does that:

```typescript
import { query } from "@anthropic-ai/claude-agent-sdk";

try {
  for await (const message of query({
    prompt: "Find and run the appropriate database query",
    options: {
      mcpServers: {
        "enterprise-tools": {
          type: "http",
          url: "https://tools.example.com/mcp"
        }
      },
      allowedTools: ["mcp__enterprise-tools__*"],
      env: {
        ...process.env,
        ENABLE_TOOL_SEARCH: "auto:5"
      }
    }
  })) {
    if (message.type === "result" && message.subtype === "success") {
      console.log(message.result);
    }
  }
} catch (error) {
  console.log(`Session ended with an error: ${error}`);
}
```

Replace the URL with your own server's. The wildcard in `allowedTools` pre-approves all tools from that server, and `auto:5` activates tool search when deferrable definitions reach 5% of the context window. Spreading `...process.env` keeps inherited variables, since `env` replaces the subprocess environment. The try/catch is there because a single-shot `query()` throws after yielding an error result.